An import script at a tea importer's IT department rejects any human sign-off attached to a Claude security item that is checked by machine. The developer assumed that people only weigh in where software can't, and that a sign-off on a passing item must be bad data.

Those records are valid. In Security posture (claude.ai Organization settings), an attestation captures what a person states about how the organization stands on a control. It is separate from a check and is not a check's output. Most controls can carry one, and that includes automatic controls such as `sso_enabled`, whether the check currently passes or fails. The script should accept `completed`, `accepted_risk`, or `control_failed` on an automatic control and store the value as a person's statement, apart from the control's result. "Most" is not "all," so the tool shouldn't assume that every control can be attested.